Who will use it, is HIPAA readiness on, and which Anthropic access programs are you in? These three checks map to the limits on one Claude Platform on AWS beta. Use beyond your own organization requires Anthropic to approve your company for offering it to customers. HIPAA readiness disqualifies the organization that has it turned on. Certain access programs are incompatible, although the Cyber Verification Program is not among them. The beta these limits govern is Enterprise Frontier Safeguards (EFS).